Privacy for a platform's prompts isn't guaranteed once the customer controls the storage. The stored copy is encrypted, yet readable records in the bucket reveal some of the text, and a bucket-holding customer who also sends requests might infer what the platform adds. For a business serving customers through Claude that has to shield its prompts from one of them, the answer in Enterprise Frontier Safeguards (EFS) is a bucket held by the platform rather than the customer.